A marketing coordinator asks Claude for help in her team's Slack channel. After posting a request she wanted to see whether Claude was still busy, and when she noticed that she had described the wrong campaign, she wanted to halt the work.

Claude Tag, through which people mention Claude in Slack, gained features for this in Claude Code 2.1.280. The release added three of Slack's native elements to Claude's threads in channels: the Working indicator, the Stop button and the thread title. The indicator stays up until Claude finishes, so its presence tells the coordinator that the task is still under way. Pressing Stop interrupts the task, which lets her end the mistaken request without waiting for it to complete.